**Q: I'm designing an internal reporting pipeline and had budgeted for a single Anthropic integration that feeds everything. Is that realistic?**

A: Expect several integrations, because Anthropic divides organization reporting among separate APIs according to the need:

- **Claude Code Analytics API:** Claude Code sessions, code changes, and tool usage, for Claude Platform organizations, called with a Console Admin API key.
- **Usage and Cost Analytics API:** token usage and costs, for Claude Console and Claude Enterprise organizations.
- **Claude Enterprise Analytics API:** engagement, adoption, and cost data for Claude Enterprise organizations, called with an Analytics API key from claude.ai.
- **Compliance API:** audit and compliance data, with key types of its own.

Credentials need planning too: a Console Admin API key cannot call the Claude Enterprise Analytics API, while an Analytics API key also works with the Usage and Cost Analytics API.